Every field can be correct and the response still go uncounted. Say a reviewer on Windows answers a Safety Case, Anthropic's investigation request in Enterprise Frontier Safeguards (beta), and a day later `status.type` still reads `open`. The cause may be how the file was saved: valid response files carry no byte order mark, and Anthropic handles one that has it as if the team never responded. Replacing the file with a valid copy works while the case is open. A known source of the mark is Windows PowerShell 5.1.